Over 2.3 million papers and preprints make up the largest count in one Claude marketplace listing, which also reports 215,000 authors, 6,200 venues and 28,000 research directions. The fields covered are deep learning, computer science and AI. These numbers are the listing's own description of what can be searched through Lacuna Research, the connector for the Lacuna knowledge graph of machine learning and AI research.